Fuzzy string matching is how a solar installer's field app currently works out which manual paragraph backs an answer, and it breaks whenever two manuals share wording. The matching is unnecessary. When manuals go to `claude-opus-5-6` through the Messages API as `search_result` blocks with citations enabled, each citation of type `search_result_location` carries a two-step address.

First, `search_result_index` says which search result in the request was cited. Second, `start_block_index` and `end_block_index` mark a slice of that result's `content` array of text blocks. All three values are integers, so the lookup is plain list indexing. In this Python snippet, `sent_results` holds every `search_result` block of the request in order, and `citation` is one citation, both as dictionaries:

```python
result = sent_results[citation["search_result_index"]]
blocks = result["content"][citation["start_block_index"]:citation["end_block_index"]]
```

The indices are 0-based, and the end index is exclusive, which matches Python slicing.